Usage logs for a spreadsheet-repair agent show that its final answers are short. Most of the Claude API spend goes to thinking and tool calls. The eval sits comfortably above the team's quality bar, and a teammate proposes jumping straight to the cheapest model.

With eval headroom and that cost profile, the steps have an order. Lower the `effort` setting first. Next, check whether a newer model exists in the same tier. Only then drop a model tier, and re-sweep effort on the new model, which means testing several effort settings again.

Reducing effort or tier is always a direct capability trade, so the developer steps down one notch at a time and reruns the eval after each. A step that saves money and loses accuracy is reverted. Free wins such as prompt caching are applied before any of this, and a one-case swing never decides the outcome.